**`X-MCP-Subscription-Id` and the required webhook headers**

`X-MCP-Subscription-Id` carries the subscription `id` on each webhook delivery in the MCP Events extension (SEP-3415, created 2026-10-05), letting the receiver pick the correct secret without parsing the body. MCP webhook delivery is a profile of Standard Webhooks, and every delivery MUST include four headers:

```
webhook-id
webhook-timestamp
webhook-signature
X-MCP-Subscription-Id
```

`webhook-timestamp` is the request's Unix timestamp in seconds. Only `X-MCP-Subscription-Id` is specific to MCP, so off-the-shelf Standard Webhooks verifiers work without modification.